**`${CLAUDE_SKILL_DIR}` in Claude Code skills**

`${CLAUDE_SKILL_DIR}` expands to the directory that contains a Claude Code skill's `SKILL.md` file. Use it in bash injection commands to reference scripts or files bundled with the skill, regardless of the current working directory. In a plugin skill, the value is the skill's own subdirectory within the plugin and not the plugin root. For a skill installed at `~/.claude/skills/render-chart/`, the variable in this path expands to that directory:

```text
"${CLAUDE_SKILL_DIR}/scripts/render.sh"
```